**Is it safe to run a config script on a schedule that keeps re-sending the same marketplace default? I don't want it registering a change every time.**

Yes, repeated writes are harmless. In the Plugins API for Claude Enterprise, sending `POST /v1/organizations/plugin_marketplaces/{marketplace_id}` with the `default_installation_preference` that the marketplace already holds changes nothing.

Expect one exception on the first run. A marketplace whose default has never been set displays `not_available`, but it does not actually hold a setting. The first write to it counts as a change whatever value you send, including `not_available` itself. So a script that reads `not_available` and writes `not_available` back can still cause one real change, and the identical writes after that are no-ops.